**Two betas, one request**

Can a single Claude API request use several beta features at once? It can: write their names as one list and put a comma between each pair. A request that needs only one beta sends that name alone, for example `mcp-client-2026-11-21` for the version of the Model Context Protocol (MCP) connector that returns images from tools. In both cases the names travel in the request's HTTP header called `anthropic-beta`.

```
anthropic-beta: mcp-client-2026-11-21
```